Tomás runs the overnight pipeline for a product catalog. His script submits work to Claude, sleeps for a fixed stretch and hopes the job is finished, because he worries that asking the server over and over might disturb it. That worry does not apply to the Claude API's Retrieve a Message Batch endpoint, part of the beta API reference. `GET /v1/messages/batches/{message_batch_id}` is idempotent, meaning that repeating the call has the same effect as making it once, and it can be used to poll for a Message Batch's completion.

He can replace the fixed sleep with a loop that repeats this request and inspects the returned batch object each time:

```bash
curl https://api.anthropic.com/v1/messages/batches/$MESSAGE_BATCH_ID \
    -H 'anthropic-version: 2026-10-21' \
    -H "Authorization: Bearer $ANTHROPIC_API_KEY"
```

The results come from a separate request to the response's `results_url`.